A grant writer kept pasting old conversations into new ones so that Claude would know what she meant by "the budget we discussed last week." Her employer runs Claude Desktop as a third-party (3P) deployment.

Claude Desktop v19.56994.1 (2026-12-22) added search of earlier chats for 3P deployments: Claude reads an earlier chat when the user refers to it. She can simply mention the conversation. If she prefers not to have this, "Search and reference chats" in Settings turns it off.

With that release, admins could turn it off by adding `mcp__session_info__list_sessions` and `mcp__session_info__read_transcript` to `disabledBuiltinTools`, which also turned off projects' main chats. Version 20.3155.1 (2026-12-24) then offered one entry, `mcp__session_info__conversation_search`, under which a project's main chat can still read its threads. Admins update all devices before removing other `mcp__session_info` entries.